If you want Bash commands approved automatically while the sandbox is on, the Python Agent SDK has a setting for it in `SandboxSettings`, named `autoAllowBashIfSandboxed`. On Python SDK v0.2.182 or later, leaving the key out means `False`, so auto-approval has to be requested explicitly. The `False` default depends on that version, and writing the value in the dict states your choice directly.

```python
sandbox_settings = {
    "enabled": True,
    "autoAllowBashIfSandboxed": True,
}
```